Timing, domain, and count restrict who else can be emailed when you accept Anthropic's Business Associate Agreement (BAA) on Claude Models on Google Cloud (Anthropic managed). The entry has to be made ahead of acceptance. Its domain has to match that of the address given at account setup. Just one is permitted, and the allowance drops to zero when the setup address is with a public email provider. These rules govern the second address that receives a copy of the acceptance record.